A data analyst resigns from a medical lab, and her laptop goes into a storage cabinet. The help desk technician figures that old Claude sessions on it will expire on their own while it sits there.

They won't. Claude Code (local mode) and Cowork (local mode) keep session data on the member's computer, and the automatic cleanup of that data runs only when a member opens the app. A laptop in a cabinet never triggers it.

The lab's Claude Enterprise organization uses the unified HIPAA configuration, under which securing and deleting local session data is the organization's job. The technician should wipe the computer now that the member has left. For machines still in use, full-disk encryption should stay on, since cleanup depends on Claude Code or Claude Desktop being opened.